**The srt sandbox account and group are per machine**

The sandbox account and sandbox group of Anthropic Sandbox Runtime (srt) on Windows (alpha) exist once per machine, not once per user, and the profile read grant goes to that group. Once any user's profile is granted, sandboxed commands started by any local user who can use the sandbox can read that profile's listed directories, including per-user tools, configuration files and directories added with `--include`. Write grants kept on project roots behave similarly: another user's sandboxed session can read a kept root, though not write it.